**A cluster that mixes amd64 and arm64 nodes**

Some Kubernetes clusters combine Linux nodes of two architectures, amd64 and arm64. For a Claude Enterprise MCP tunnel on release 3.0.0, published December 15, 2026, images existed for both kinds, since they were built for `linux/amd64` and for `linux/arm64`. That held for both images in the release, `tunnel-gateway` and `tunnel-client`.